**Belt and suspenders for JSON returns a 400**

A developer who wants reliable JSON from a Claude 4.5 or earlier model might both start the reply with `{` in a final `assistant` message (a prefill) and attach a schema through `output_config.format`. The Messages API rejects that pairing with a 400 error. Dropping the prefill and ending on a `user` message leaves the schema to do the work. This is structured outputs: Claude's response conforms to the schema, and a field such as a priority level can be held to set choices with an `enum`. Capitalization is the exception to that limit on Claude 5.5 and earlier models.